An in-house team reports status through a board memo, and Anthropic's litigation-legal plugin (claude-for-legal repository) regards a written client update as the solo lawyer's counterpart. When a solo user shares a redacted update email or letter, Claude is instructed to read it and carry its structure and tone into the house-style section. Related questions cover update frequency and form, default settlement posture with clients, the lawyer's personal framework for case value or exposure, and who gives second opinions, where "nobody — I decide on my own" is an offered answer. All of this sits in the solo path of the `/cold-start-interview` skill.